**Added my HTTP MCP server to Claude Code as `http://localhost:8000`, and it fails with "MCP endpoint not found". The server is running. What's wrong?**

Your URL is missing its path, which is `/mcp` by default in the MCP Python SDK. The command `claude mcp list` checks Claude Code's connection, and without the path it reports:

```plaintext
rooms-http: http://localhost:8000 (HTTP) - ✘ Failed to connect — MCP endpoint not found at http://localhost:8000. Check the URL in your MCP config.
```

With the complete URL, `http://localhost:8000/mcp`, the same command shows success:

```plaintext
rooms-http: http://localhost:8000/mcp (HTTP) - ✔ Connected
```

In these lines, `rooms-http` is the name given to the server when it was added. After the check shows Connected, you can start Claude Code and use the server.